**Which union member holds an MCP toolset?**

For custom tools I write `{OfTool: ...}`. What's the equivalent for the MCP connector in the Anthropic Go SDK, and can I configure the server's tools from there?

**Answer:** Use `OfMCPToolset`, inside a `[]anthropic.BetaToolUnionParam` slice, because the connector is a beta feature called through `client.Beta.Messages.New` with `anthropic.AnthropicBetaMCPClient2025_11_20`.

```go
Tools: []anthropic.BetaToolUnionParam{
    {OfMCPToolset: &anthropic.BetaMCPToolsetParam{MCPServerName: "my-server"}},
},
```

`MCPServerName` has to name a server declared in the same request's `MCPServers`. For configuration, `BetaMCPToolsetParam` can also carry `DefaultConfig`, of type `anthropic.BetaMCPToolDefaultConfigParam`, and `Configs`, a `map[string]anthropic.BetaMCPToolConfigParam` keyed by tool name for per-tool settings.